**One session found another session's files in `/workspace`. Bug?**

*I deployed Anthropic's sample webhook handler for Claude Managed Agents self-hosted workers (beta). An agent listed `/workspace` and saw output from an unrelated session. Surely each session gets a clean directory?*

That's how the sample is built. It executes all claimed work items inside a single process, and items triggered by different webhook deliveries run concurrently. The sessions therefore see the same filesystem, which covers `/workspace` and also `/mnt/memory`.

Pay particular attention if several sessions attach the same memory store: in this setup you need to isolate those sessions from one another. For stronger separation in general, use the sandbox-per-session pattern, where a poller launches a fresh sandbox for each claimed session. It gives you a fresh filesystem, resource limits, or per-session network controls.